**Q: Syntax check: when an Agent Skill names a tool from an MCP server, is it a dot, a slash, or something else between server and tool?**

It's a colon. An Agent Skill should always refer to an MCP (Model Context Protocol) tool as `ServerName:tool_name`, with the server's name first and the tool's name within that server second.

```markdown
Use the BigQuery:bigquery_schema tool to retrieve table schemas.
Use the GitHub:create_issue tool to create issues.
```

In the first line, `BigQuery` is the server and `bigquery_schema` is its tool. In the second, `GitHub` is the server and `create_issue` is the tool. This form is called a fully qualified tool name, and using it avoids "tool not found" errors.